Why didn't last week's spend move after someone edited a claude.ai project's cost code today? Usage stays with the value that was on the project at the moment of use, whether the label is later added, edited or deleted. A related surprise is a tagged chat or session outside any project showing no tag value, which happens because only labels on the project itself are counted. Both rules govern project tag reports in the Usage and Cost Analytics API, a beta feature for Claude Enterprise organizations.